Reading a full Slack thread and writing results back into it was something Firecrawl's in-house Claude-powered bot couldn't do. Starting in late June 2026, the company shifted workflows off that bot one by one and retained it only for jobs wired into the support system, Anthropic's case study says. The destination was Claude Tag, Anthropic's agent for team channels, which handles threads that way and runs in sandboxes that Firecrawl doesn't have to maintain.